Why would a new Enterprise Admin API key with `read:compliance_activities` fail to see the Activity Feed of all the linked organizations under its Claude Enterprise parent organization? The place of creation is one thing to check. For new keys, Compliance API scopes extend to every linked organization only when the key comes from one site, and keys made elsewhere lack that reach. The site is admin.claude.com.